# Reference card: what the API writes from a `browser_state` block

For Claude's browser use tool (`browser_toolset_20260801`), the API turns your `browser_state` block into two kinds of text. *Download lines* come from download entries in `state_changes`. The *Tab Context footer* comes from `tabs`.

| Result that carries the block | Download lines | Footer |
| --- | --- | --- |
| Has text, such as a click acknowledgment | Yes | Yes, unless the same state was already rendered |
| `zoom` | Yes | Never |
| No `text` block, no download event | Not applicable | No |
| No `text` block, with a download event | Yes, as a new text block | Yes, following the lines |
| Empty `tabs`, call had no `tab_id` | Yes | No, since there is no tab to name |

Tab-management results such as `switch_tab` also carry download lines.

**Order.** Your text comes first, then a blank line, then one line per download entry in the order you listed them, and the footer last. You don't have to describe the download yourself. A completion reads:

```text
Download completed with download_id: dl-1, URL: "https://example.com/pricing/price-list.csv". Saved to "/home/user/downloads/price-list.csv". Size: 48213 bytes.
```

**Footer layout.** It opens with `Tab Context:`, continues with `- Executed on tab_id: tab-1`, and ends with `- Available tabs:` plus one line per tab, for example `• tab_id tab-1: "Documentation" (https://example.com/docs)`. These lines omit `(current)`. The executed-on tab is the call's `tab_id` input, or the active tab if the call had none.

**Image-only results.** A `screenshot` that returns just an image and a block (row three) leaves nothing remembered, and the tab context surfaces on the next result holding both text and a block. A brief text block beside the image gets the change to Claude immediately.